**Why might a fallback model get skipped under the tool runner?**

*Using the SDK's beta tool runner with `fallbacks` set. One of my listed models apparently never ran. I didn't set up anything unusual, so what could explain it?*

Message threads could be the reason. For server-side fallback, the beta Claude Messages API feature that retries a refused request on another model, the API might skip a fallback model when the request is on a message thread. You can be on one without having asked for it, because the SDK's beta tool runner uses a thread by default.

To see what actually ran, inspect `usage.iterations` in the response. A `fallback_message` entry there means a fallback model ran, and its `model` field names which one.